# Which credential lists work items on your platform?

The beta List Work Items endpoint, `GET /v1/environments/{environment_id}/work`, reports the work items in an environment. The right credential depends on where the request goes, and in none of the three cases below is it a Claude API key.

**Calling `api.anthropic.com` directly.** Send the environment key in an `Authorization: Bearer` header. A Claude API key is rejected here.

**Working on Claude Platform on AWS.** Use AWS credentials in place of the environment key. The request goes to a regional host, is signed with curl's `--aws-sigv4` option, and carries a session token and a workspace ID in headers:

```bash
curl https://aws-external-anthropic.$AWS_REGION.api.aws/v1/environments/$ENVIRONMENT_ID/work \
    -H 'anthropic-version: 2026-10-21' \
    -H 'anthropic-beta: managed-agents-2026-04-01' \
    --aws-sigv4 "aws:amz:$AWS_REGION:aws-external-anthropic" \
    --user "$AWS_ACCESS_KEY_ID:$AWS_SECRET_ACCESS_KEY" \
    -H "x-amz-security-token: $AWS_SESSION_TOKEN" \
    -H "anthropic-workspace-id: $ANTHROPIC_AWS_WORKSPACE_ID"
```

**Working on Claude Models on Google Cloud (Anthropic managed).** Use Google Cloud credentials instead of the environment key. The bearer token is an access token printed by `gcloud`, and both the project and the workspace are part of the URL:

```bash
curl https://claude.googleapis.com/v1/projects/$ANTHROPIC_GOOGLE_CLOUD_PROJECT/locations/global/workspaces/$ANTHROPIC_GOOGLE_CLOUD_WORKSPACE_ID/invoke/v1/environments/$ENVIRONMENT_ID/work \
    -H 'anthropic-version: 2026-10-21' \
    -H 'anthropic-beta: managed-agents-2026-04-01' \
    -H "Authorization: Bearer $(gcloud auth application-default print-access-token)"
```

Two of the three routes use an `Authorization: Bearer` header with different contents: the environment key on the direct route, and a `gcloud` access token on Google Cloud. The AWS call authenticates through `--aws-sigv4`, `--user` and `x-amz-security-token`. All three URLs end in the same path, `/v1/environments/$ENVIRONMENT_ID/work`.